Starting with nothing but a session ID such as `sesn_abc123`, an application can end up with a Claude Managed Agents session file saved as `output.txt`. The session ID scopes a file listing, the listing yields file IDs, and a file ID yields content to write out. The listing also passes the beta value `managed-agents-2026-04-01`. In the Claude PHP SDK these steps are `list` (with `scopeID` and `betas`) and `download`, both on `$client->beta->files`.

```php
$sessionFiles = $client->beta->files->list(
    scopeID: $session->id,
    betas: ['managed-agents-2026-04-01'],
);
$fileID = $sessionFiles->data[0]->id;
file_put_contents('output.txt', $client->beta->files->download($fileID));
```